Claude's requests to Google Cloud can be turned away because of where a project sits, apart from its IAM grants. A Google Cloud identity connection in Claude Tag makes a token exchange, a service account request when one is named, and the API call itself, and each has its own API and project. Whenever one of those projects is inside a perimeter restricting that API, the fix is an ingress rule on that VPC Service Controls perimeter.